**If I DM Claude in Slack instead of tagging it in a channel, whose access and whose usage limit apply?**

Yours, on both counts. With Claude Tag, which is in beta on the Team and Enterprise plans, Slack direct messages and the assistant panel behave differently from channels. In those two places, Claude carries your own account capabilities. The usage counts against your own seat and that seat's limits, not against the Claude Tag balance.

Channels work the other way. When someone tags @Claude in a channel, Claude works under its own identity with the access attached to that channel's scope, and the usage is billed to the organization rather than to an individual seat.